**Briefing for reviewers: checking a Section 8 draft from the clinical-trial-protocol skill**

**What is being reviewed.** Section 8 of a protocol, "Study Assessments and Procedures," comes from Step 4 of the clinical-trial-protocol skill, whose instructions are in `references/04-protocol-operations.md` in Anthropic's life-sciences GitHub repository.

**Expected length.** The target for Section 8 as a whole is 800 lines. Adverse Events and Serious Adverse Events (8.3) is allotted 300 lines, Safety and Other Assessments (8.2) is allotted 200, and Efficacy Assessments (8.1) is allotted 100.

**Completeness of 8.3.** The skill labels it critical that Claude generate every adverse event subsection, 8.3.1 through 8.3.9, with complete regulatory definitions. A draft that skips one of them has missed that instruction.

**Laboratory tests in 8.2.** Two panels should appear: a complete blood count with differential, marked as not requiring fasting, and a comprehensive metabolic panel, to which creatinine clearance is added using the Cockcroft-Gault equation. Coagulation tests (PT/INR and aPTT) and urinalysis are conditional, so they belong in the draft only when relevant to the study. Disease-specific labs are listed alongside these, and reference ranges are the local lab's normal ranges.

**Physical examinations in 8.2.** The type of examination depends on the visit. Baseline and final visits call for a complete physical examination covering all body systems. Interim visits call for a directed physical examination, which concentrates on findings related to the intervention.